**Q: How do I tell whether our MCP deployment should use Enterprise-Managed Authorization or stick with users authorizing servers themselves?**

Look at who manages application access in your organization. The Enterprise-Managed Authorization extension for the Model Context Protocol (MCP), which routes access decisions through your identity provider, is the fit in situations like these:

- You are deploying MCP in a corporate environment where IT manages access to all business applications.
- You have organizational access policies to enforce, so only authorized employees may access specific MCP servers.
- You want to add or revoke access to MCP servers from a single admin console.

If you are building a consumer application instead, the standard model, where each user authorizes an MCP client for each server, is ideal because it leaves individuals in control of what accesses their data.